**The All connectors row**

All connectors is the top row on the Connectors tab of a custom role in a Claude Enterprise organization. The permission level chosen in it, such as "Needs approval" or "Blocked," becomes the baseline for every connector at once, and the baseline also covers any connector that the organization adds later. Admins use the row to establish the role's default and then override individual connectors in the rows below it, which list each connector the organization has added. The tab is reached through Organization settings > Roles.